The holidays are three weeks away, and Ingrid's garden centre will close early on several days. Last year her Google listing showed the normal times and customers arrived at a locked gate. She also has new photos to add and a few reviews waiting for an answer, but she does not want anything changed without seeing it first.

The Windsor.ai for Local Business plugin, listed in the Claude marketplace, handles these tasks from Claude through Windsor.ai. It can answer Google reviews, publish local posts, and keep hours, holiday hours, services and photos current. The condition matters to Ingrid: the plugin makes these changes after the user approves them. Her holiday hours, the new photos and the review replies go out once she has given her approval.